**Test plan for a Python loop that uses async tools with the Claude Messages API**

Scope: a loop with a slow tool, `run_tests`, which runs in the background as an async tool, and a quick tool, `list_packages`, which is answered right away. Async tools need a model that supports them. The SDK's tool runner doesn't support them, so the loop calls the API itself. The entry point uses two application functions: `run_loop` drives the conversation, and `end_running_calls` cleans up.

```python
try:
    run_loop()
finally:
    end_running_calls()
```

**Case 1: two calls to the slow tool.** Feed the loop a response that calls `run_tests` for two packages. Parallel tool use allows several calls in a single response, so code that expects exactly one will drop a call. Pass condition: both calls are answered.

**Case 2: quick and slow together.** Feed it a response that calls both `list_packages` and `run_tests`. Some of the calls in a parallel response can be async while the others aren't. Pass condition: the quick call gets its answer right away, and the slow call gets a running result (an answer that stands in until the work finishes), followed later by its final result.

**Case 3: `max_tokens`.** This stop reason ends the loop early. Trigger it while a test run is in progress. Pass condition: `end_running_calls` adds unsent final results to `messages`, stops the work, and ends each running call with a `failed` result, without sending a request.

**Case 4: `refusal`.** This stop reason also ends the loop early, and the pass condition matches case 3.

**Case 5: another early stop.** `max_tokens` and `refusal` are examples, not the complete set of stop reasons that end the loop early. Pass condition: cleanup doesn't depend on matching those two values.